Giving or withdrawing a share of a member-owned Plugin happens in claude.ai, where members manage their shares. A script in a Claude Enterprise organization cannot grant or remove a share through the Plugins API, because that API only reads shares. The reading call is List Plugin Shares (`GET /v1/organizations/plugins/{plugin_id}/shares`) in the Claude API. To find out who granted a listed share, look at the Plugin's `owner`, since the owner gave every one of them.